An application that needs to consume a Claude Messages API response incrementally, in either synchronous or asynchronous code, can do both with the Anthropic Python SDK, which supports sync and async streams. Python developers, like TypeScript developers, have more than one streaming approach in their SDK. For a PHP application, the way to get a streamed Message is the Anthropic PHP SDK's `createStream()`.